Claude Science includes built-in scientific renderers that display common research objects natively. In Anthropic's research app they show protein structures, DNA sequences, multiple sequence alignments, genome tracks, and small molecules. These appear alongside more general formats: spreadsheets, interactive HTML, PDFs, notebooks, and live LaTeX and Markdown for manuscript editing.